**Q: Who needs to be involved to set up Claude auto-connect? I'm the Claude admin, but someone else manages the helpdesk tool.**

You'll need that person too. Setting up Claude auto-connect, the feature that connects members to supported apps on first use without a sign-in screen, requires an admin in Claude and an admin in the connected app. Your role as Claude admin covers one side, and your colleague covers the app's side. For some connectors there is an express admin setup that takes just one approval on the connected app's screen. Anthropic describes express setup as available on some connectors only, so it may or may not apply to your helpdesk tool.